**Handling the three kinds of `Grep` result (TypeScript Agent SDK)**

A search by Claude's `Grep` tool can come back as a list of files, as content with matches, or as matching-line counts for each file. In the TypeScript Agent SDK these correspond to the `mode` values `"files_with_matches"`, `"content"` and `"count"`. Code can rely on `numFiles` and `filenames` in all three cases. It should allow for the absence of `mode`, `content`, `numLines`, `numMatches`, `totalFiles`, `totalLines`, `appliedLimit`, `appliedOffset`, `timedOut` and `stoppedByMessage`. One type, `GrepOutput`, covers all three shapes.